Litigation Legal, a plugin in the Claude marketplace that manages a litigation portfolio and produces work such as claim charts and brief drafts, is described in its listing as adjusting to the user's practice setting. The listing's wording is "Adapts to how you work litigation: in-house, firm, or solo."